How does Claude Sonnet 3.7 perform, and what safety details has Anthropic published for it? Both questions point to one document on www.anthropic.com. Its path, `/claude-3-7-sonnet-system-card`, writes the version before the family name, so the link to bookmark is https://www.anthropic.com/claude-3-7-sonnet-system-card. In the Claude Platform documentation this link appears under the name Claude Sonnet 3.7 System Card.